**Checking Claude's authorizations on Google Cloud**

A contracting specialist at a federal agency gets a question from a program office that works on Google Cloud: have Anthropic's models been cleared for government workloads there, and at what levels? She wants a dated statement that she can cite in her reply.

Anthropic published one on April 2, 2025, in an article titled "Claude on Google Cloud’s Vertex AI: FedRAMP High and IL2 Authorized." It announced that Claude was authorized for two kinds of workloads on Google Cloud's Vertex AI, FedRAMP High and IL2. Anthropic said the authorization enabled federal agencies and defense organizations to use its models while meeting strict compliance requirements.

Her reply names the platform (Vertex AI), both authorization levels (FedRAMP High and IL2) and the April 2, 2025 date. It attributes the statement about meeting compliance requirements to Anthropic.